Memory import is a Claude feature that transfers memory from other AI providers into Claude. It is available to Free, Pro, Max, and Ultra users. The feature covers memory and not past chats: importing conversation history from another AI provider into Claude is not possible at this time. Details are in the Help Center article "Import and export your memory from Claude."